A developer builds an internal panel showing how close each product-description agent is to its spending limit for an online shop. She wants to know whether the figure on the panel is precisely the one that decides when an agent stops.

It is close, though not identical. In Claude Managed Agents (beta, header `managed-agents-2026-04-01`), a session budget is checked against the exact, unrounded list cost, meaning the session's consumption priced at public list rates. The `list_cost` values reported on the session and on its events are whole cents, rounded to the nearest cent. A reported value can therefore sit up to half a cent above or below the amount that enforcement uses. A reported `"50"` might stand for 49.6 cents, still under a 50-cent cap. Her panel can display `list_cost`, but it should read the session's `stop_reason` of `budget_reached` to show a pause.